`JSONOutputFormat` is an object type in the Claude Messages API that describes a JSON output format. It has two fields. The `type` field holds the value `"json_schema"`, and the `schema` field is a map, typed `map[unknown]`, that contains the JSON schema of the format. The outline below leaves the schema map empty to show only the two fields.

```json
{
  "type": "json_schema",
  "schema": {}
}
```